A bridge-design agent on Claude Opus 5.5 hands each candidate structure to a load simulation, waits roughly 15 minutes, and then calls the Claude API again with the same engineering handbook at the top of the prompt. By then the stored copy is gone.

This is the case for the 1-hour lifetime (TTL) of Claude prompt caching. Its write costs 2× base input price, and that price pays off in one window only: start-to-start gaps of 5-60 minutes between requests that share a prefix. An agentic side-task or a generation running past 5 minutes between reads falls in it, and so does a user who replies after 20 minutes.

```json
"cache_control": {"type": "ephemeral", "ttl": "1h"}
```

Claude Fable 5.2, Claude Fable 5.1 and their Mythos counterparts differ: a `max_tokens: 0` keep-alive on the 5-minute TTL usually costs less on them.